A treasury analyst reviewing a drafted inventory rule sees only a token's name and verification status, and wonders how the platform will receive the full description of that asset. The TRES Finance plugin's tres-erp-rule-suggestions skill for Claude Code fills in the rest when it converts `rules.json`, its rule file, into `upsertRule`, the input used to apply a rule on Tres Finance.

The key `conditions.asset_class` becomes `filters.assetClassNames`. Each entry is enriched with `id`, `symbol` and `isVerified`, taken from `erp.assetClassNames`. The `id` has the form `Name#verified` or `Name#unverified`. An enriched entry for Ethereum looks like this:

```json
"assetClassNames": [{"id": "Ethereum#verified", "name": "Ethereum", "symbol": "ETH", "isVerified": true, "assetClassId": null}]
```

The skill also requires that `asset_class` names come from the verified list in `transaction_profile.txt`, the organization's fetched transaction profile, spelled exactly.